An engineer for a recruiting marketplace is writing his own scripts to build an Amazon S3 bucket for Claude. His team normally creates encryption keys in a central AWS account, and he wonders whether that pattern fits here.

It doesn't fit customer-owned storage in Enterprise Frontier Safeguards (beta), where the bucket holds a workspace's Sealed Safety Data. A self-built KMS key must match the CloudFormation template from the Claude Console's **Connect storage** dialog. That means a single-region, symmetric key with rotation on, created in the bucket's AWS account and in the bucket's region.

He also copies the template's key policy, which does two jobs. It lets his account administer the key, and it lets Amazon S3 call `kms:GenerateDataKey` for this account and this bucket. S3 Inventory needs that second permission to deliver its daily reports.